**What DNS value does the `cma-sandboxes` chart for Claude Managed Agents want on GKE Autopilot? And how do I tell what my Standard cluster uses?**

Autopilot clusters use Cloud DNS, so add this top-level setting to `cma-values.yaml`, the values file for the chart that runs Claude Managed Agents (beta) sandboxes:

```yaml
gke: {dns: cloudDns}
```

The same value applies to any cluster on Cloud DNS for GKE, with or without NodeLocal DNSCache.

For a Standard cluster, open the cluster's page in the Google Cloud console and read the **DNS provider** field. If it shows Cloud DNS, use the setting above. A cluster on kube-dns without the cache needs no `gke` setting. One on kube-dns with NodeLocal DNSCache needs a different value, `nodeLocalCache`, plus `kubeDnsUpstreamIP`.